**I want Claude to just know my work already, but I don't know how to design the files. How do I begin?**

Ask Claude to build a folder structure that it can both read and write, and start by requesting location options. This prompt works as an opener:

```
My goal is to ensure you have the context you need about my work, my goals, my preferences, etc. without me having to tell you every time. I would like to set this up as a folder structure that you have read and write access to. First, give me three different options for where we can create this folder.
```

Then talk it through, ask clarifying questions, and continue until Claude has set up the folders. A perfect first layout isn't needed, because the structure is very easy to change later.